**Refreshing snapshots and handling warnings in the Anthropic Python SDK's tests**

To update HTTP snapshots in the anthropic-sdk-python repository, a contributor passes the snapshot-fix flag, `-n0` and `--http-record` through the test script:

```sh
./scripts/test --inline-snapshot=fix -n0 --http-record
```

Leaving off `--http-record` gives the ordinary snapshot refresh. The `-n0` argument is required because the tests run under xdist. A separate rule concerns warnings: a change that emits a new one breaks the test run, since pytest in this repository is configured with `filterwarnings = error`.